**Before I sit down with the Claude Console's agent builder, what should I have prepared? I like to draft things ahead of time.**

Prepare answers for four fields, because the builder steps through each part of a Claude Managed Agents agent definition: the model and system prompt, MCP servers, tools, and skills. The first field asks you to pick a model and write the system prompt, and the Console gives you a full-width editor for that text. The other three cover remote MCP servers added by URL, a pre-built agent toolset plus MCP tools, and Anthropic or custom skills from your organization's library. A chosen model and a draft prompt are enough to fill in the first field. The builder is in beta on every model.